A developer at a hot-air balloon tour company wants Claude to call a flight-planning tool server on the office network over an outbound-only, encrypted connection. He has a Claude API account and asks how to get started.

MCP tunnels on Claude Platform match that need, with outbound-only connectivity and end-to-end encryption among their defaults. The feature is a research preview, and trying it begins with requesting access at https://claude.com/form/mcp-tunnels.

He should also confirm which product his instructions are written for. Claude Enterprise has its own steps for three tasks: tracking expiry dates, responding to a compromised tunnel and removing a tunnel. A Claude Enterprise customer follows those. Since the balloon company builds on Claude Platform, the Platform procedures for hardening, breach response and teardown are the ones that apply.